Last week a technical writer blocked sandboxed scripts from editing one subfolder of her documentation project. She has since dropped that rule from her settings, yet the subfolder still refuses writes.

This is expected in Anthropic Sandbox Runtime (srt) on Windows (alpha). The write grant on an `allowWrite` root, a directory listed as writable, is kept between sessions. Any `denyRead` or `denyWrite` entries beneath that kept root are kept with it. Later sessions add to those entries but do not remove them, so a session that no longer lists the subfolder leaves the earlier deny in place.

A second rule holds under a kept root: sandboxed programs cannot change the permissions of files they create there. A script of hers that writes a file and then adjusts its permissions cannot complete the second step.